During a screen share, the primary owner at a museum consortium creates a credential for a staff roster tool and reaches for the close button. "We can look it up again tomorrow," he says, and the developer stops him.

The credential is an Enterprise Admin API key, made on the API settings page in claude.ai for a Claude Enterprise organization. Its full secret appears only once, right after creation, so it has to be copied at that moment and stored in a secrets manager. The secret starts with `sk-ant-api01-`, which lets the developer check that the pasted value begins correctly.

An Enterprise Admin API key doesn't expire, so the stored secret stays in use until someone replaces it. Replacing means creating a new key, switching the roster tool to it, confirming that its calls succeed, and deleting the old key.